**How to point Claude Desktop on third-party (3P) at AWS or Google Cloud**

Claude Desktop on third-party (3P) is the arrangement in which model inference travels through a provider that your organization configures. The setting named `inferenceProvider` selects that provider. These steps cover the two options that Anthropic announced in December 2026: Claude Platform on AWS and Claude Models on Google Cloud (Anthropic managed).

1. **Confirm that your organization runs Claude Desktop on 3P.** Anthropic offers both providers to organizations that run Claude Desktop this way.
2. **Check the Claude Desktop version.** Availability of both providers begins with version 19.9903.0, so look for that version or a later one.
3. **Decide which provider should handle inference.** The two new choices are the AWS provider and the Google Cloud provider.
4. **Set `inferenceProvider` to the matching value.** For Claude Platform on AWS, the value is `anthropicAws`. For Claude Models on Google Cloud (Anthropic managed), the value is `anthropicGoogleCloud`.
5. **Read the docs for more.** Anthropic describes setting `inferenceProvider` as the way to start and refers administrators to the docs for more details.

As an example, suppose an administrator runs Claude Desktop 19.9903.0 on 3P and wants inference to go through Claude Platform on AWS. That administrator begins by giving `inferenceProvider` the value `anthropicAws`. A counterpart at another organization who wants the Google Cloud option uses `anthropicGoogleCloud` in the same setting.